Separating eligible end customers' traffic from the rest has an earlier step for some companies on Claude Platform. End customers are a company's own customers, and the eligible ones can be offered zero data retention (ZDR). If the company's workspaces have standard data retention, an admin's acceptance of the Platform Zero Data Retention terms alone leaves them that way. The missing piece is Legacy ZDR, and the Anthropic account team is the party to ask about getting it before any traffic is separated.